Installing Claude artifacts as apps, a beta feature that Anthropic announced on November 24, 2026, is available on all plans in Claude Desktop on Mac and Windows. It gives an artifact its own desktop icon and window. Two kinds of organization are excluded: those with HIPAA-ready configurations and those with hybrid deployments can't install artifacts as apps.